**Still on Claude Opus 4.6 for desktop automation. How big can my screenshots be?**

*A colleague told me Claude handles roughly 3.75 megapixels now, so I was about to delete our resize step.*

Keep it. The larger allowance starts with Claude Opus 4.7. For computer use on models earlier than that, a screenshot may be at most 1,568 pixels on its long edge and approximately 1.15 megapixels overall.

Both conditions must hold. A 1440x900 capture passes the edge test, yet at about 1.3 megapixels it exceeds the total and needs shrinking, while 1280x720 (about 0.92 megapixels) satisfies both. Claude Opus 4.6 supports computer use only through the `computer_20251124` tool version, which requires a beta header.